The state management pattern of the `playground` skill, in Anthropic's claude-plugins-official repository, keeps a single `state` object. Every control in the HTML playground writes to it and every render reads from it. On change, each control calls `updateAll()`, which runs `renderPreview()` to update the visual and `updatePrompt()` to rebuild the prompt text.

```javascript
const state = { /* all configurable values */ };

function updateAll() {
  renderPreview(); // update the visual
  updatePrompt();  // rebuild the prompt text
}
// Every control calls updateAll() on change
```